**Four mistaken beliefs about credentials for the Anthropic Terraform provider**

Each belief below concerns the beta provider `anthropics/anthropic` running on the Claude API.

*"An Admin API key can manage everything in the organization."* Its coverage is narrower. Among the main organization types it works for `anthropic_workspace`, `anthropic_workspace_member` and `anthropic_external_key`. Service accounts, federation issuers and federation rules fall outside it.

*"If the plan errors on a federation issuer, the issuer was deleted and should be dropped from state."* A login or federation profile lacking `org:admin` is unable to see service account and federation resources, whether or not they exist. Plan, apply and destroy all halt with an error on reaching them, and the state keeps them. Running `terraform state rm` is the wrong response. Supply an `org:admin` credential to the provider block that manages them, then plan once more: anything truly missing shows up as a proposed creation.

*"Adding `workspace_id` points my organization-level block at a workspace."* A block with an organization-level credential can't set that argument. The only exception, available from provider 0.2.0, is an API key that is neither an Admin API key nor scoped to a workspace. Such a key acts in the workspace that `workspace_id` names.

*"Federation environment variables do the same job as a federation profile."* `ANTHROPIC_FEDERATION_RULE_ID` and its companions break wherever the API honors an identity token just once, which is the default on GitHub Actions. `terraform apply` makes two connections, and it is the profile that stores the access token for the second.